# Troubleshooting: who can and can't reach a self-hosted Claude Managed Agents server

**An application on another machine can't connect to the API.**
The server's default address for API requests is `127.0.0.1:8400`, which only the same machine can reach. Set `server.addr` to change the address and port. Under the Docker Compose stack, port 8400 is published on the Docker host's loopback address, `127.0.0.1`. To publish it on another address, set `CMA_PUBLISH_ADDRESS` in `.env`.

**A machine on the local network reaches port 8400, although Compose publishes it on loopback.**
Check the Docker Engine version. Some releases before 28.3.3 let machines on the host's local network reach a port that is published on loopback. Run 28.3.3 or later.

**The console loads for someone who hasn't signed in.**
This is expected. The console is a webpage that the server serves by default on the API's address and port, and loading it takes no credential. Any action in it requires signing in through your identity provider. You can also turn the console off.

**A remote scraper gets nothing from the Prometheus metrics endpoint.**
The endpoint is off by default. This environment variable turns it on:

```
OTEL_METRICS_EXPORTER=prometheus
```

With that variable and no address set, the endpoint listens on `localhost:9464`, so a scraper on another machine can't reach it.

**Metrics are reachable from unrelated pods on Kubernetes.**
The endpoint asks for no credential, so reach depends on where it listens. When the server Helm chart turns it on, every server pod listens on port 9464. Whatever has a route to a pod's address can reach it unless a NetworkPolicy blocks that traffic.